# Design note: an operations dashboard for Managed Agents sessions

**Goal.** Show live progress for a Claude Managed Agents session (beta header `managed-agents-2026-04-01`) using one connection to the primary stream, `GET /v1/sessions/{session_id}/events/stream`.

**Thread panel.** A thread's status events are emitted on its own stream, and those of child threads are cross-posted to the primary stream, so one connection covers child status. The labels map as follows:

| Event | Meaning |
|---|---|
| `BetaManagedAgentsSessionThreadStatusRunningEvent` | The thread began executing. |
| `BetaManagedAgentsSessionThreadStatusIdleEvent` | The thread yielded and awaits input. |
| `BetaManagedAgentsSessionThreadStatusRescheduledEvent` | A transient error occurred, and the retry is automatic. |
| `BetaManagedAgentsSessionThreadStatusTerminatedEvent` | The thread accepts no further input. |

**Background work panel.** Each row is a workflow run, meaning background work started by the session's agent. A row is added on `BetaManagedAgentsWorkflowRunCreatedEvent`, which comes once and ahead of the run's other `workflow_run.*` events. It is frozen on `workflow_run.status_ended`, which also comes once and is the final one. In between, the badge toggles: `workflow_run.status_running` fires at the start of execution and at each resume, and `workflow_run.status_idle` fires whenever the run goes idle for any cause. The state machine must allow created to idle, since a run may start idle, and idle to ended, since a run that ends while idle emits no running event in between.

**Cost panel.** `BetaManagedAgentsSessionUsageEvent` is a periodic snapshot of cumulative usage and tracked list cost. The panel displays the latest snapshot. Adding snapshots together would count the same usage repeatedly.

**Shutdown.** On `session.deleted`, the dashboard stamps the session with the event's `processed_at` and closes the view. That event ends every active stream for the session, and no more events follow.